# Security review questions: Code sessions in Claude for Government

These answers concern Code, the software development mode of Claude Desktop.

**Does Claude ask before running a shell command in the macOS or Linux sandbox?**
Not by default. Administrators can require a prompt before Claude uses its shell tool with **Require approval for each command**, a sub-setting on the **Shell commands** card.

**What can a sandboxed command touch?**
It can write to the session's folder, to other folders permitted by **Allowed workspace folders**, and to temporary locations. It can read whatever the user's account can open, unless **Block reads outside workspace folders** is on (Claude Desktop 1.46388.1 or later).

**Does the Blocked shell commands list cover everything Claude runs?**
No. Commands that Claude types into the Code tab's terminal, the user's own shell, are not blocked by that list. **Require approval for each command** applies to those terminal commands whichever permission mode the session uses.

**We also deploy Claude Code's own managed settings to these devices. Do our hooks and permission rules there apply?**
That depends on whether your organization's Claude Code settings reach Code sessions. If they do, Claude Code uses them instead of the policy in the managed settings, hooks and permission rules included. Keys that Claude Code reads from every admin source are the exception. The restrictions that Claude Desktop applies as managed policy apply as well, except where your organization's settings override them.

**And if the organization's settings don't reach those sessions?**
The `parentSettingsBehavior` value in the managed settings then determines whether Claude Desktop's managed-policy restrictions, the sandbox among them, still apply beside those settings.